**The `Usage` object and the `ResultMessage.usage` dict**

The TypeScript Claude Agent SDK types the prompt cache fields, `cache_creation_input_tokens` and `cache_read_input_tokens`, on its `Usage` object. The Python SDK exposes the same two values as keys in the `ResultMessage.usage` dict, so they are looked up by name. Python types `usage` as optional, which means it should be checked for `None` before any lookup:

```python
from claude_agent_sdk import query, ResultMessage
import asyncio


async def main():
    async for message in query(prompt="Summarize this project"):
        if isinstance(message, ResultMessage) and message.usage is not None:
            print(message.usage.get("cache_read_input_tokens", 0))


asyncio.run(main())
```